# Choosing an alert method for new Safety Cases and Safety Notices

Under Enterprise Frontier Safeguards (beta), Anthropic delivers Safety Cases (requests to investigate a set of messages) and some Safety Notices (messages about those cases) as files in your Case bucket. An alert on every new file lets your team respond promptly. The right method depends on the storage provider.

**Amazon S3, scheduled listing.** A recurring job calls `ListObjectsV2` on `review-cases/` and `review-notices/`, compares the results with those of its last run, and raises an alert for each object that wasn't there before. Pick this if you prefer a job over an event rule.

**Amazon S3, AWS CloudTrail.** Enable CloudTrail data events for the same two prefixes, then create an Amazon EventBridge rule that matches both `PutObject` and `CompleteMultipartUpload`. The rule matches writes, and Anthropic can write a Safety Case file again, for instance when the case closes. One file can therefore trigger several matches, so the handler should open the file and read `status` before treating the match as a new case.

**Amazon S3, bucket notification settings.** Anthropic advises against this route. The setup file that deploys the bucket asks you to leave its configuration alone afterward, with setting `ReviewExpiryDays` as the only exception. Both methods above work with no change to the bucket. Lifecycle rules are off limits to direct edits too: a missing required rule or an added expiry rule makes the bucket fail **Test setup** or a later check.

**Google Cloud Storage.** A bucket set up with the Claude Console's Terraform file puts every path under a folder named after your Anthropic organization ID. Schedule calls to the JSON API's `Objects: list` method for `<organization ID>/review-cases/` and `<organization ID>/review-notices/`, and alert whenever a new object appears.